Learning Output Style showed 42,241 installs on its listing in the claude.com plugin marketplace. The plugin gives Claude Code an interactive learning mode that requests meaningful code contributions from the user at decision points, asking for 5-10 lines of code rather than providing complete solutions. The figure is the count that the listing displayed.